**Are GitHub issues on the Rust SDK reserved for bugs? I only have a question and a feature idea.**

They are open to both. For the Anthropic Rust SDK, opening an issue on GitHub is the way to ask a question, report a bug or make a suggestion. The repository is https://github.com/anthropics/anthropic-sdk-rust, and its issues page is https://github.com/anthropics/anthropic-sdk-rust/issues. The names differ a little between places: the organization is `anthropics`, the repository is `anthropic-sdk-rust`, and the crate that you install with `cargo add anthropic` is simply `anthropic`. The SDK is in beta, and minor releases before version 1.0 can include breaking changes.